**Worked example: preparing a morning note with the LSEG plugin for Claude**

Drafting morning notes with real-time news is one of the uses named in the marketplace listing for the LSEG plugin for Claude. The others are DCF (discounted cash flow) models with live yield curves, portfolio rebalancing with current cross-asset pricing, and deal analysis with actual financing economics. In the listing's account, orchestration is Claude's job and the institutional-grade content comes from LSEG. Suppose a strategist wants a note with a macro opening, a rates idea and an equity view.

**Step 1: the macro opening.** The strategist picks an economy and uses Macro & Rates Dashboard, which works for any major economy. It monitors economic indicators, yield curve shapes, real rate decomposition and financial conditions.

**Step 2: the rates idea.** Swap Curve Strategy supplies this part. It builds a full swap curve, overlays government and inflation curves, and computes curve metrics like butterflies and 2s10s slope, the difference between two-year and ten-year rates. Its trade recommendations are DV01-neutral, where DV01 measures the value change from a one-basis-point rate move.

**Step 3: the equity view.** Equity Research generates a research snapshot. IBES consensus estimates, historical fundamentals, price performance and macro context are brought together into an investment thesis.

**Step 4: the draft.** With those three pieces and real-time news, the strategist asks Claude to draft the note.